**How can I tell whether I've received all the compliance groups?**

*My first call to the Claude API's `/v1/compliance/groups` came back with a big batch, but I honestly can't tell if that's everything. How do I know, and how would I get the rest?*

Two fields in the `GET /v1/compliance/groups` response answer that. The boolean `has_more` says whether more records exist beyond the current result set. The `next_page` field, a string or null, holds the token for the following page:

```json
{
  "has_more": true,
  "next_page": "cGFnZV90b2tlbl9leGFtcGxlXzE3MzQ1Njc4OTA="
}
```

When `has_more` is true, send the `next_page` value as the `page` query parameter in your next request, and repeat until `has_more` is false. The token is opaque, so pass it along without parsing it.